An engineer on a developer tools team sends bare code fragments to a relevance-scoring model, and short snippets get ranked poorly because nothing shows where they belong. The Claude Cookbook guide "Enhancing RAG with contextual retrieval" (September 13, 2024) handles this by giving its reranker more to read.

A reranker is a model that rescores retrieved candidates, and the guide uses Cohere's `rerank-english-v3.0`. In contextual retrieval, each chunk already has a generated contextual description. The guide passes both the original chunk content and that description to the reranker, so it has rich information for precise relevance judgments. The Python code joins the two fields into one string per candidate:

```python
documents = [
    f"{res['metadata']['original_content']}\n\nContext: {res['metadata']['contextualized_content']}"
    for res in semantic_results
]
```

Here `semantic_results` holds the candidates from the vector search, `original_content` is the chunk itself, and `contextualized_content` is its description.